Paying about 1.8 times as much per task for an equivalent score was the outcome of one two-model configuration Anthropic tested on Chartography, a chart-reading benchmark. The pair reached 65.0 for $0.47 USD a chart, within run-to-run noise of the 67.5 that Claude Fable 5.1 earned by itself at `medium` effort. The working model, Claude Opus 5 at low effort, asked for advice on 88% of tasks. Consulting that often made its Claude Fable 5.1 advisor costlier than using Fable 5.1 outright.